**Q: I pick a server in the MCP Inspector CLI with `--server <name>`. I assume the same flag works with `--tui`?**

It doesn't. The MCP Inspector TUI, the Inspector's terminal interface, has no `--server <name>` flag, which is one way it differs from the CLI. Rather than taking a single entry from the command line, the TUI reads a catalog or config file, loads every server in that file, and shows them in an on-screen list where you make your choice.

Point it at the whole file:

```bash
mcp-inspector --tui --catalog mcp.json
```

Then select the server you want from the list and press `c` to connect. Using `--config mcp.json` also loads all the servers, but as a read-only session.